**An agent that searches and fetches pages, and one that doesn't**

Searching the web and fetching pages are switched per tool when you create a Managed Agent (beta) with Anthropic's `ant` CLI. For research work, turn on both by passing this flag to `ant beta:agents create`:

```sh
--tool '{type: agent_toolset_20260401, default_config: {permission_policy: {type: auto}}, configs: [{name: web_fetch, enabled: true}, {name: web_search, enabled: true}]}'
```

When the job involves no web access, keep the same value and change each `enabled: true` to `enabled: false`. The two switches are the `web_search` and `web_fetch` entries of the built-in `agent_toolset_20260401`.